**Which MCP auth spec versions does Claude follow?**

Three of them. Claude's OAuth client follows the MCP (Model Context Protocol) authorization specifications dated 2025-03-26, 2025-06-18, and 2025-11-25. This matters when your MCP server, which people use in Claude as a connector, signs users in with OAuth 2.0. In that case, check the specification version your authorization setup was built on against those three dates. Keep in mind that Claude's OAuth client also differs from the generic MCP specification in a few places, so matching a version is one check among several. Client registration, the redirect URI, and token refresh need reviewing too.